**Q: We have an internal system with its own API, and we'd like Claude to be able to do things in it, like booking meeting rooms. What are my options?**

There are three routes. The first is direct API calls: you build an app with the Claude API, and that app talks to your system. The second is a command line tool (CLI), which Claude Code runs in a terminal just as a developer would. The third is an MCP server, which uses the Model Context Protocol to give Claude tools that act through your system's API. Which one fits depends on where people will be asking Claude: in chat in the Claude app, in Claude Code, or inside one app that you build.